"Which credential does this part of our automation need?" asks Tomás, a DevOps contractor wiring up a client's Claude API organization. His job includes creating workload identity federation rules and attaching workspaces to them, and the client handed him an Admin API key.

The key is the wrong credential for that work. In the Claude API's Organization endpoints, everything under `/v1/organizations/federation_rules` refuses Admin API keys and instead demands an OAuth access token scoped to `org:admin`. This holds for creating, listing, getting, updating and archiving rules, and equally for the nested endpoints that add, list and remove a rule's workspaces, such as:

```
POST /v1/organizations/federation_rules/{federation_rule_id}/workspaces
```

Tomás can get a suitable token from `ant auth login --scope org:admin`, or from a workload identity federation rule. With that token in hand, both halves of his task use one kind of credential.